Looking at an example results folder, Sam counted four kinds of JSON file and assumed he had to type them all before testing his invoice-sorting Agent Skill. He put the job off for a week.

In Agent Skills evals, the structured tests of a skill's output, the main file authored by hand is `evals/evals.json`, which sits in the skill directory and lists the test cases. The others are produced during the eval process: `grading.json` with the results of assertions (pass/fail checks), `timing.json` with tokens and duration, and `benchmark.json` with aggregated statistics. Any of three parties may produce them: the agent, scripts, or the skill author.

Sam's starting task is therefore one file with a few prompts and expected outputs. Once runs are under way, he can have the agent or a script write the other files, or fill them in himself.